**Q: No figure available for a competitor. Under the competitive-analysis skill, Claude just leaves that cell empty?**

A: It shouldn't. The `competitive-analysis` skill in Anthropic's anthropics/financial-services repository says missing data is never blank. Claude is instructed to show a gap as "-" or "N/A", and to mark estimates with an "[E]" flag. The numbers that do appear need backing as well: every number carries a citation naming the company, the document and the date, in this form:

```
[Company] [Document] ([Date])
```

Both rules belong to the skill's data comparability standard, which applies across the whole competitive landscape deck.